**Pointing a slash command at files reliably**

A file named in a Claude Code slash command may not exist when the command runs, so the command should deal with that absence gracefully. Clear, project-relative paths such as `@src/old-version.js` or `@package.json`, where `@` includes the file's contents, leave no doubt about which file is meant. For matching files by pattern, the Glob tool is worth considering. This guidance on explicit paths, existence checks, relative paths and glob support forms the file reference best practices of the plugin-dev plugin's command-development skill.